A developer who wants streamed output from a Claude API agent and also wants to write the tool-use loop personally can do both in TypeScript. On each pass through the loop, open a stream for live events, then collect the complete message for the tool-handling code to work with. The Anthropic TypeScript SDK calls for those steps are `client.messages.stream()` and `await stream.finalMessage()`, and the resulting pattern is known as a streaming manual loop.